Daniel has a train to catch in ten minutes and a long refactor he wants Claude Code to finish. His usual trick is to leave the laptop open in his bag and hope it stays awake.

A cloud session removes the need for that. It is a Claude Code session that runs on cloud infrastructure instead of his machine, which is why it keeps running after he closes the laptop. He can start one from the terminal:

```
claude --cloud
```

By default, the infrastructure is managed by Anthropic. The alternative is a self-hosted environment, one that his organization operates itself. In both cases the work happens somewhere other than Daniel's laptop, so he can shut the lid and board the train.